Years of tuning have gone into a crossword app's prompts, and its developer has no wish to leave the Claude 4 generation yet. The app labels solver comments with `claude-haiku-4-5-20251001` and handles longer messages with `claude-sonnet-4-6`. A regular expression digs the labels out of free text, and it breaks often.

Structured outputs on Claude Platform replace that regular expression: the request includes a JSON schema, and Claude's response follows it. Both of the app's models support the feature. The Claude 4-generation models that support structured outputs are:

- Opus: `claude-opus-4-8`, `claude-opus-4-7`, `claude-opus-4-6`, `claude-opus-4-5-20251101`
- Sonnet: `claude-sonnet-4-6`
- Haiku: `claude-haiku-4-5-20251001`

In the Python SDK, the developer keeps the current identifier in `model`, calls `client.messages.parse()` with a Pydantic class as `output_format`, and reads the labels from `response.parsed_output`. The dated identifiers are written in full, date included.